**Question:** Could we archive a suspect Claude Enterprise MCP tunnel for a few hours, investigate, then bring it back so our connector URLs keep working?

**Answer:** That plan won't work, because archiving is permanent. Afterward you add your connectors again, and they get new URLs.

When the tunnel does need to go, an Owner opens **Organization settings > Tunnels**, selects **Archive** in the tunnel's three-dot menu, and then tells the engineer who runs the tunnel stack. Archiving closes the tunnel's connections. A tunnel that is already archived doesn't need this step. If the only possible compromise is an Owner's account, check each tunnel first and archive only one with an unknown certificate or token.